On a Friday afternoon, Amara notices that a contractor pasted the secret for one of her organization's webhooks into a shared chat. She wants that value to stop working and needs a replacement.

The Claude beta API has a call that replaces an organization webhook endpoint's signing secret:

```
POST /v1/organizations/webhooks/{webhook_endpoint_id}/regenerate_signing_secret
```

Two conditions shape how she uses it. The old secret stops working immediately, so there is no overlap period during which both are valid. The new secret appears only in the response to this call, so she has to save it from that response at once. She prepares the place where the new value will go before sending the request, then copies it over straight away.